**The kill switch for poll and push in SEP-3415**

The kill switch in SEP-3415, the Model Context Protocol (MCP) Events extension proposal created 2026-10-05, is the client's way of halting event delivery. For poll mode, where the client calls `events/poll`, it consists of no longer polling. For push mode, where `events/stream` is a long-lived request delivering events as notifications, the step depends on the transport. On HTTP the client aborts the request stream, and on stdio it sends `notifications/cancelled`.